`convert_pdf_to_images.py` converts a PDF into PNG files, producing one image for each page. The script belongs to the pdf skill in Anthropic's anthropics/skills GitHub repository and is run from the directory that contains FORMS.md, with the PDF and an output directory as its arguments:

```
python scripts/convert_pdf_to_images.py <file.pdf> <output_directory>
```

In the fillable-form instructions, Claude runs it after extracting the field information and then analyzes the images to determine the purpose of each form field.